# Decision Guide: Choosing a Device Research Track in the Clinical Trial Protocol Skill

The Clinical Trial Protocol skill, published in Anthropic's `anthropics/healthcare` repository on GitHub, tells Claude to pick a regulatory research track for a medical device according to its FDA class.

**First, establish the class (Step 2A.1).** Claude is to look up the device type in the FDA Product Classification Database and record the class (I, II or III), the product code, the CFR regulation in the form 21 CFR XXX.XXXX, and the official classification name. Special controls are recorded if the device is Class II.

**Then apply the pathway decision (Step 2A.2).**

*Is the device Class III (high-risk)?* Run the PMA Research Track. PMA stands for premarket approval. The PMA Database serves for researching Class III approvals, and 21 CFR 814 for understanding PMA requirements.

*Is it Class II (moderate-risk)?* Run the 510(k) Research Track, named for the 510(k) premarket notification. The 510(k) Database is where predicate devices are searched for, and 21 CFR 807 Subpart E is the reference for 510(k) requirements.

*Is it Class II with no predicates found?* Consider the De Novo Track. The De Novo Database is used to find precedents for novel devices, and 21 CFR 860.260 is the reference for the De Novo process.

*Is it Class I?* Check exemption status before anything else. An exempt device moves straight on to Step 3, the FDA Guidance Search. A device that is not exempt goes through the 510(k) Research Track.

According to the skill's README, its protocols do not substitute for professional biostatistician review, FDA Pre-Submission meetings or legal review.